Whether the Compliance API is currently on for an organization is recorded in one field of its Compliance Settings. After a call to `POST /v1/organizations/compliance_settings`, the Update Compliance Settings endpoint in the beta part of the Claude API reference, a developer can read that status from the returned object. The field that reports it is `state`, whose `type` is either `enabled` or `disabled`.